**Two Claude Cowork workflows compared: reply drafting and the overnight sweep**

Anthropic's business development team describes two Claude Cowork workflows in the webinar "Claude for Business Development Representatives". One produces email drafts, and the other produces signals about accounts. Business development representatives (BDRs) use the output of both.

| | Inbox reply drafting | Overnight account sweep |
|---|---|---|
| What it works on | An inbox that grew from 50 emails a day to hundreds | Every account |
| How it runs | It drafts replies automatically | It runs overnight |
| What it produces | Replies in the rep's tone and format | Warm signals such as hiring intent and funding news |
| What the rep gets | Drafts ready for sign-off | Knowledge of where to focus at the start of the day |

The two differ in what the rep does next. With the inbox workflow, the automated part is the drafting, and the reply is prepared for the rep to sign off. With the sweep, the checking happens during the night, so the rep begins work with the signals already pulled. Hiring intent and funding news are examples, and the sweep also pulls other warm signals.

Beyond these two demonstrations, the webinar teaches how to create a repeatable workflow for a team. Anthropic's stated aim is to turn hours of manual account research into an outreach-ready workflow, which a team can build using the same Claude Cowork connectors and skills.